**How current are the numbers from the Usage and Cost Analytics API? Yesterday's total moved overnight.**

That movement is expected. Each response from the Usage and Cost Analytics API (in beta) carries a `data_refreshed_at` timestamp. Any usage later than that moment is either absent or only partly counted, and usage from before it can be incomplete as well. New usage usually shows up within 4 hours, though the delay can reach 24 hours.

Figures can also be revised afterward, and a month's values have no set date on which they become final, so a closed month can still shift.

If no data is available for any part of the range you asked for, the response has `data_refreshed_at` set to `null` and an empty `data` list.